**Custom slash commands in Claude Code 1.0.30**

Custom slash commands are commands that Claude Code users define themselves, for example in a file such as `.claude/commands/frontend/component.md`. Claude Code 1.0.30, released on June 24, 2025, gave them three abilities. They could run bash output, they could @-mention files, and they could enable thinking by including thinking keywords.